# Pre-launch checklist for a Claude Sonnet 5.5 chat assistant with tools

Run these checks before releasing a chat product on the Claude API in which users watch Claude Sonnet 5.5 search and work through multistep requests.

**1. Log the block types from one long turn.** Between tool calls the model writes notes on what it found and what comes next. Short remarks are `text` blocks, while notes beyond a sentence or two are progress-update `thinking` blocks. When `thinking.display` is at its default, those blocks carry empty text. A chat window that shows only `text` can then seem idle, and real-time products suffer most from that. Confirm what the interface displays during the turn.

**2. Confirm that exact text has a route to the user.** Sometimes the model has to show a code snippet or ask a question partway through a turn. Give it a tool that sends the user a message.

- The prompt tells the model to reserve that tool for such content.
- The tool is present in the session's first request, so `tools` (C# and Go: `Tools`) never changes later.

**3. Test questions whose answers change over time.** Ask about a current fee or an eligibility rule. Claude Sonnet 5.5 sometimes answers these from training knowledge. If the product includes a search tool, the system prompt should contain:

```text
Use the search tool to check specifics that may have changed since your training, such as what is allowed, required, or charged, even when you feel confident. For researched work such as a report or a comparison, gather current sources rather than writing from your training knowledge.
```